# The `description` field in Agent Skills

`description` is one of the two required fields in the YAML frontmatter of an Agent Skills `SKILL.md` file. It cannot be empty, and its length must fall between 1 and 1024 characters. The text should cover two things: what the skill does and when to use it. Authors should also work in specific keywords, since these help agents identify the tasks for which the skill is relevant.